**Okay, so my EFS bucket on S3 has a `transcripts/` prefix. What can Anthropic's role for it do once a Transcript has landed there?**

It can list and permanently delete versions, but it can't read the Transcript. In Enterprise Frontier Safeguards (EFS, in beta) customer-owned storage on Amazon S3, the IAM role named `anthropic-efs-<RoleDigest>-transcripts` is one of seven roles that give Anthropic access to your bucket, where `RoleDigest` is a 20-character value specific to your setup. Anthropic uses this role to write Transcripts under `transcripts/`, and the role can also list their versions and delete them permanently.

On your bucket's KMS key, the role has `kms:GenerateDataKey` and `kms:Decrypt`. Holding `kms:Decrypt` doesn't change the limit on reading.